**Code Simplifier's install count**

Code Simplifier is a plugin in the Claude plugin marketplace on claude.com that provides an autonomous agent for simplifying and refining code while preserving its functionality. The plugin's listing showed an install figure of 346,763. That number appeared in a field labeled "Installs" near the top of the listing, and it is the count as displayed on the marketplace page itself.